**Why not load the JWT once at startup?**

A back end that reads its token a single time would go on holding the old value after the token in the file has been replaced. The JWT that Linked billing (beta, Claude API) sends to `auth.claude.com` rotates, which is why the sample code fetches it from its file on every request. This JWT is the client assertion, issued by the developer's identity provider, and the file's location is given by `CLIENT_ASSERTION_FILE`.